# Design note: keeping MCP credentials fresh in Claude Code

A remote MCP server's credential can expire during a session. How Claude Code renews it depends on whether the server authenticates through OAuth or through a `headersHelper`, the configured command that outputs headers as JSON when Claude Code connects.

## With OAuth

Refreshing an access token avoids another trip to the browser. If you pinned the requested permissions with `oauth.scopes` and the authorization server lists `offline_access` in its `scopes_supported`, Claude Code adds `offline_access` to the pinned scopes so the token can be refreshed without a new browser sign-in.

## With a helper

Renewal means running the command again. Claude Code does so in these cases, always subject to the trust rule for project and local-scope servers:

* **Every connection.** The helper runs fresh at session start and on reconnect. Nothing is cached between runs, so token reuse is the script's job.
* **A rejected tool call.** On `401 Unauthorized` or `403 Forbidden`, Claude Code re-runs the helper automatically, reconnects with the new headers, and retries the call one time. Only a failed retry makes `/mcp` show the server as needing authentication.

One consequence for script authors follows from these two rules. A script that stores a token and returns it unchanged sends the same rejected credential on the single retry.

## The two paths don't stack

When the helper's output contains an `Authorization` header, that credential is the server's authentication, and Claude Code doesn't fall back to OAuth for the server.

Timing also changes what you see. If the server rejects the helper's credential while connecting, Claude Code reports a failed connection instead of a need to authenticate. Correct the credential the helper returns, then reconnect from `/mcp` so the helper runs again.